A corporate development manager opens a peer valuation workbook and finds it tiring to read. Grid lines box in every cell, columns vary in width, and 261400 appears with no comma. He wants a list of fixes before the file goes to the board.

Anthropic's financial-services repository on GitHub contains the comps-analysis skill, which teaches Claude to build comparable company analyses in Excel. Its optional formatting checklist aims for a clean, minimal appearance. It asks for no borders at all. Column widths are set to a uniform, even width, which it says creates a clean, professional appearance. Row heights are kept consistent, typically 20-25pt for data rows. All metrics are center-aligned so the sheet looks uniform. Numbers carry proper decimal precision and thousands separators, so his figure becomes 261,400.

The checklist is marked optional and can be adapted to the preferences of the person using the workbook.